On models with preserved thinking, the thinking blocks in a conversation depend on what precedes them. If code using the Claude SDK tool runner (beta) edits the system prompt, the tools or an earlier message, the thinking blocks after that edit are invalidated, and the next request can get a 400 error. The error is possible even when the request never asked for thinking, so avoid editing anything the runner has already sent.